Jonas loads descriptions of his tools' inputs from JSON files at startup, and he has been forcing them through type casts to satisfy the TypeScript compiler. His teammate Adaeze has a different annoyance: her traces do not show what kind of refusal a declined request was, so she logs it separately.

One release of the Anthropic TypeScript SDK addressed both. Version 1.21.0, dated 2026-12-14, changed the types to accept a plain map for a custom tool's input schema, the description of the inputs that the tool takes. Jonas can pass his loaded key-value object as that schema. The same version added the refusal category to the client's OpenTelemetry spans, the records that make up a trace, so Adaeze can read the category there. Both of them need version 1.21.0 or later.